A QA engineer, Farid, reviews an agent's edits only after the run has ended, and sometimes decides then that they should go. File checkpointing in the Claude Agent SDK supports a rewind after the fact, provided he saved the session ID along with the checkpoint UUID (the UUID of the user message that started the turn). Checkpoints are tied to the session that created them, so that session has to be resumed.

In Python, the ID comes from a `ResultMessage`:

```python
async for message in client.receive_response():
    if isinstance(message, ResultMessage):
        session_id = message.session_id
```

In TypeScript, he reads it from any message that has the field:

```typescript
for await (const message of response) {
  if ("session_id" in message) {
    sessionId = message.session_id;
  }
}
```

The saved value then goes into the `resume` option. File checkpointing must have been enabled on the original session for the rewind to find its checkpoint.